Afraid of losing a long debugging conversation, a freelance web developer pastes each exchange with Claude Code into a notes file before closing the terminal.

Claude Code already keeps that record. As she works, it saves the conversation locally, writing each message, tool use, and result to a plaintext JSONL file under this directory:

```
~/.claude/projects/
```

The saved file is what makes three things possible: rewinding a session to an earlier state, resuming it later, and forking it into a separate copy. To pick the conversation up again, she can run `claude --continue` or `claude --resume`. In addition to the conversation, Claude Code snapshots the files that Claude edits, so those files can be restored. Her notes file duplicates what is already stored on her machine.